The three failure layers of an MCP tunnel (research preview on Claude Platform) come with a fixed order of inspection:

1. The outbound connection to the tunnel edge.
2. The inner TLS that runs from Anthropic to your proxy.
3. Routing and IP validation on the way to the upstream MCP server.

Any failed request through the tunnel broke at one of these layers, so work down the list from the top.